**Questions and answers: how Prosper Global staff described the Claude pilot**

*What is Prosper Global, and where did it test Claude?*
Prosper Global is a global humanitarian organization. The Claude customer story about it focuses on the Community Accountability Reporting Mechanism (CARM), which lets the people the organization serves ask a question, make a suggestion, or report a problem. CARM staff tested Claude for translating feedback, tagging it by theme, and proposing a severity grade that a trained staff member reviewed.

*Were the benefits limited to CARM?*
According to the story, they extended well beyond that one team. Emily Joy, a director on the corporate partnerships team, pointed to "the work that Claude has enabled that just wouldn't have been possible before."

*Which reaction stayed with the organization's AI manager?*
Nayid Orozco, Prosper Global's AI Solutions and Delivery Manager, recalled a comment from a colleague in monitoring, evaluation, and learning (MEL). That colleague's biggest worry was that Claude might go away once the pilot ended.

*What did Orozco conclude from it?*
He took it as a sign of adoption. In his words, "When the loudest complaint is fear of losing the tool, that tells you something about how embedded it had become."

*What was planned for CARM afterward?*
The next step was a move from testing to a real rollout. Prosper Global planned to bring the shared Claude Project, a setup meant to hold the CARM grading guidance and standard prompts, to feedback staff in more countries.